**What does the `inline-tools-2026-09-15` beta change for tool definitions?**

It lets you change a tool's definition under the same name without breaking preserved thinking on the Claude API. Normally, editing a description or schema in `tools` mid-conversation fails the prefix check (the test that everything before a replayed `thinking` block is unchanged) as `tool_schema_changed`.

With the beta, you append a `tool_addition` that carries the new definition instead of editing what you already sent. Without it, no append-only form can express a same-name change, so the only way to offer the changed text is under a new tool name. A `tool_addition` goes in an appended `role: "system"` message, which some models, such as Claude Sonnet 5, don't accept.